Marisol runs a small landscaping business and keeps her books in QuickBooks Online. Every Friday she faces the same chores: sort the week's bank transactions, check that accounts add up, bill her clients and see how the month is going. She already works in Claude and wonders whether the bookkeeping could happen there too.

The Intuit QuickBooks Plugin, listed in the Claude marketplace on claude.com, is built for that. It brings everyday QuickBooks Online bookkeeping and accounting work into Claude. Its listing names the four jobs on Marisol's Friday list: categorizing bank transactions, reconciling accounts, sending invoices and running reports. To start, she opens the Intuit QuickBooks page at claude.com/marketplace/plugins/intuit-quickbooks-labs and chooses "Add to Claude."